# Worked example: one delete request and its response on Amazon Bedrock

A developer has finished a prototype and wants to remove the memory store it used. She calls the beta Delete a Memory Store endpoint of the Claude API on Amazon Bedrock, knowing that the call is irreversible. With her region, AWS credentials and store ID in environment variables, she runs:

```bash
curl https://bedrock.$AWS_REGION.amazonaws.com/anthropic/v1/memory_stores/$MEMORY_STORE_ID \
    -X DELETE \
    -H 'anthropic-version: 2026-10-21' \
    -H 'anthropic-beta: managed-agents-2026-04-01' \
    --aws-sigv4 "aws:amz:$AWS_REGION:bedrock" \
    --user "$AWS_ACCESS_KEY_ID:$AWS_SECRET_ACCESS_KEY" \
    -H "x-amz-security-token: $AWS_SESSION_TOKEN"
```

Two of the `-H` lines carry Anthropic headers. The endpoint marks both as optional: `anthropic-version` takes a string, and `anthropic-beta` takes an array of AnthropicBeta values. She sends the same values as Anthropic's example request, `2026-10-21` for the version and `managed-agents-2026-04-01` for the beta.

A successful call comes back with status 200 and a JSON object of three fields. With placeholder values for the two IDs, it reads:

```json
{
  "id": "id",
  "memory_store_id": "memory_store_id",
  "type": "memory_store_deleted"
}
```

The fields are `id`, `memory_store_id` and `type`. She looks at `type` first, and the value `"memory_store_deleted"` tells her that this body is the confirmation of a deletion. After that she removes the old store ID from the prototype's configuration, because the store it pointed to can't be brought back.